A project-management assistant on Claude Opus 5.6 reaches a ticket tracker through the MCP connector. Its own code never touches past messages, yet a long conversation suddenly fails with a "bound to a different conversation" 400 error on the day the tracker's MCP server ships a new tool.

The error comes from the prefix check. When a thinking block is sent back to Claude Opus 5.6, the API verifies that the `system` prompt, tools and messages before it haven't changed. With the MCP connector and no pinned list, a change to a server's tools can fail that check, even though the application itself edited nothing.

Pinning MCP tool lists, a beta feature, guards against this. The developer should use a pinned list for the tracker's server, and treat pinning as a migration step for any MCP connector integration moving to Claude Opus 5.6.